**How Claude Code chooses between an API key and a subscription**

Claude Code can authenticate with a subscription that the user logs into, or with an API key stored in an environment variable named `ANTHROPIC_API_KEY`. An environment variable is a named value that programs started from a terminal can read. When a key and a subscription login are both present, the key wins. This order is intentional, and its purpose is to give users flexibility in choosing how they authenticate.

The order decides who pays. With a key set in the environment, usage is charged at API pay-as-you-go rates to the API account associated with that key. Being logged in does not change this. A person signed into Claude Code with a claude.ai subscription is still billed through the key, and so is a person signed in with a different Console account.

Subscribers who want their plan's included usage should therefore leave `ANTHROPIC_API_KEY` unset, which also prevents unexpected API charges. Someone who needs a particular key once in a while should set it temporarily, only for the time it is needed.

Claude Code flags a conflict between the two credentials at two moments:

1. During initial setup, if it detects an API key among the environment variables, it asks the user to confirm which authentication method to use.
2. After a successful login, if both credentials are active, it displays a notification about the potential for unexpected API charges.